The front-end developer of a wedding-speech writing service asks the back-end team what her "Approve billing" link has to contain. She expects a dozen values and has started a form with hidden fields for the scope, the return address and the rest.

The link needs only two. In Claude Platform OAuth (beta, so the flow can change), the back end first sends the full set of authorization parameters to the pushed authorization request (PAR) endpoint, `https://auth.claude.com/v1/oauth/par`. The reply is HTTP 201 with `request_uri` and `expires_in`. The browser then goes to the authorization endpoint with the app's `client_id` and that `request_uri`, and with no other parameters:

```text
https://auth.claude.com/oauth/authorize?client_id=<client ID>&request_uri=<value from the PAR response>
```